A bicycle-parts shop's agent asks the shop's own code to look up stock levels. One lookup is still outstanding when the run reaches its spending limit, and the developer wonders whether the answer can still be delivered.

It can. A Claude Managed Agents session at its budget cap accepts only settle events, which resolve work already in progress instead of starting new work: `user.tool_confirmation`, `user.tool_result`, `user.custom_tool_result` and `user.interrupt`. The stock answer to a custom tool goes through as `user.custom_tool_result`.

An event that starts new work, such as a `user.message` asking about another part, gets a 400 naming that list. A `user.interrupt` sent while all threads are paused at the cap is accepted but ignored: it changes nothing and never appears in the event list. None of these events resumes the session, which continues only when the budget is raised or removed.